Noor's developers finished a private GitHub repository of Claude plugins, and as Owner of the nonprofit's Claude Team plan she has to get it in front of staff. Connecting it as a GitHub-synced marketplace (Team and Enterprise plans) takes four steps:

1. Make sure both Cowork and Skills are enabled for the organization.
2. Go to Organization settings > Plugins & skills and click the "Marketplaces" tab.
3. Click "Add plugins," then select "Sync from GitHub."
4. Enter the repository in owner/repo format, for example `acme-corp/claude-plugins`.

Two credentials are involved. Noor's personal GitHub token is verified to confirm that she has access, and Cowork then uses its GitHub App installation token for sync operations. If she can't see the repo, she should make sure the Claude GitHub App is installed in that repository.